# QuickBooks, Xero, Zoho Books and MYOB in the month-end-prep skill

The month-end-prep skill in Anthropic's small-business plugin regards ledgers as peers, and any connected one can run the monthly close. They expose different data, so the skill reads each in its own way. Step 2 fetches the target month's Profit & Loss report (revenue, COGS, gross margin, operating expenses, net income) and the register, which each ledger defines differently. Each also has its own "needs attention" signal.

| Ledger | Register | "Needs attention" signal |
|---|---|---|
| QuickBooks | The transaction list, every income and expense line | Uncategorized lines ("Uncategorized," blank, "Ask My Accountant") and the Needs Review flag |
| Xero | Bills, invoices and the bank-transaction queue, with that scope stated in the close packet | Bank lines still unreconciled at month end |
| Zoho Books | Invoices, expenses and purchase orders | The `uncategorized_transactions` count on each bank account |

Zoho Books has one more difference: its connector has no report endpoint, so the P&L comes from an export.

The ledgers diverge again when processor payouts are reconciled. The skill checks the bank feed before any CSV match, and this applies wherever a ledger carries a bank feed with a reconciled state. That is the usual case in Xero. It also covers QuickBooks bank-feed lines when the connector exposes them. MYOB holds no bank side at all, and Zoho Books exposes balances without a bank-transaction list, so a close on either goes straight to the CSV match.

When two ledgers are connected, the skill directs Claude to ask which holds the books being closed. The other is consulted only for what it alone holds, and no figure is added up across the two.